**Did Claude finish on its own, or did my delimiter end it?**

*My prompt template uses a custom stop sequence to mark the end of a record. For logging, I'd like to separate replies that Claude wrapped up by itself from replies that my marker halted. Does the Claude API expose that?*

Yes, through `stop_reason` on the Messages response. The value `end_turn` means Claude brought its response to a natural finish. The value `stop_sequence` means generation ran into a custom stop sequence and halted there. In the TypeScript SDK:

```typescript
if (response.stop_reason === "end_turn") {
  console.log("Claude finished naturally");
} else if (response.stop_reason === "stop_sequence") {
  console.log("Hit a custom stop sequence");
}
```

Keep in mind that `stop_reason` has other values as well, such as `max_tokens` and `refusal`, so those two branches do not cover every response.